**Thinking removal is one-way**

Removing a thinking block from a Claude API conversation cannot be safely undone on models with preserved thinking, such as Claude Fable 5.1, Claude Mythos 5.1 and Claude Opus 5.5. These models sign each thinking block against the conversation that produced it. Blocks generated after a removal belong to the history without the missing block, so reinserting it invalidates the thinking produced while it was gone. Once a block is out, it stays out of all later requests.